*Half our tools are local functions and half are MCP connectors. Do they behave differently when I resend a saved Messages request?*

They do. Your local functions don't execute in a replay, because their results already sit in the captured request. Server-side tools are another matter: web search, code execution and MCP connectors run again on the Claude API side if the model calls them.

The `drop_block_probe.py` script, which replays captures to test preserved thinking on models like Claude Mythos 5.1, closes that gap by setting `tool_choice` to `none` on every request that declares tools. No tool of either kind can then be called. A homemade replay should do the same and leave the tool list intact, since the preserved-thinking check compares it.